**I'm sure the Code tab in Claude Desktop has a Summary transcript view. I always used it, and now I can't find it. Where did it go?**

Summary belongs to older releases. Claude Desktop versions before 1.46388.1 list it among the Code tab's transcript view modes, the settings that control how much detail the chat shows. From that version on, the modes are Normal, Thinking, and Verbose. Any session you left set to Summary opens in Normal once you update. Normal collapses tool calls into summaries while showing Claude's full text responses, and you can move to another mode with **Ctrl+O** on macOS or Windows.